**Q: Beginner with two questions about the Claude Agent SDK for TypeScript. Can I see what's filling up the context window? And must I invent a session ID for each user message I send?**

For the first, call `getContextUsage()`. Version 0.2.86 of the Claude Agent SDK for TypeScript added this control method, which retrieves a breakdown of context window usage by category, so you can see how the space is divided up.

For the second, no. The same version made `session_id` optional in the `SDKUserMessage` type. Callers no longer need to provide a session ID when sending user messages, because the SDK assigns one automatically. Older code that fills in `session_id` only to satisfy the type can leave it out from 0.2.86 onward.